Server-side fallback, configured through `fallbacks` in the Claude API, can move a request that has a structured outputs schema from an earlier model to a later one, provided that a `fallbacks` entry names the later model. Naming the later model in `model` is the only other route. Earlier models here are Claude Mythos Preview and those versioned 5.5 or lower. A model alias does not move such a request, and neither does this setting:

```
fallbacks: "default"
```